**Progressive tool discovery in MCP**

Progressive tool discovery is an approach available to Model Context Protocol (MCP) clients that federate many servers. It is the alternative to loading every tool upfront. In the basic pattern, an AI application fetches the tools of all connected MCP servers and combines them into a single registry for the language model. A client that federates a large number of servers can choose progressive tool discovery in place of that full initial load. It is an option, not a requirement.